**The name `browser` in a request that uses the toolset**

`browser` is the name under which the Claude API's browser use toolset appears, for instance in `"toolset_name": "browser"` on results. Once `tools` contains a `browser_toolset_20260801` entry, no other tool in that array may be named `browser`, and no second browser toolset entry may be present. A request that breaks either rule is answered with `invalid_request_error`, and Claude never starts on it.